A per-server `timeout` in Claude Code's `.mcp.json` does more than override `MCP_TOOL_TIMEOUT`. When it is at least 1000, it also sets the minimum idle window for that MCP server's tool calls. As a result, `CLAUDE_CODE_MCP_TOOL_IDLE_TIMEOUT` never aborts those calls sooner than the server's `timeout`. This floor requires Claude Code v2.1.203 or later.